Rafael's CRM connector is already listed in Claude's Connectors Directory. He adds the production server address to his test organization, opens the connector, and finds no place to configure automatic sign-in for users.

The URL is the cause. He is testing Enterprise Managed Auth (Claude Team and Enterprise plans), which is configured on a connector's **Auto-connect** row. A connector at a listing's URL shows that row only after Anthropic marks the listing as supporting Enterprise Managed Auth or enables it for the organization. Anthropic marks only Verified listings.

The standard test path is to add the MCP server as a custom connector for the organization. Because Rafael's server is in the directory, he should use a different URL from the listing's, such as a staging deployment, signed in as an Owner or Primary Owner.